Mechanics at a repair shop talk through engine faults with a diagnostic chat built on Claude Opus 5.6. Once a session grows long, the app pauses to condense the history, and the mechanic stands at the car waiting for an answer.

Background compaction, also called async compaction, removes that pause. It is a Claude API beta, enabled with the header `compact-2026-09-04`. The app requests an on-demand compaction summary, the conversation carries on with its full history, and the returned compaction block is swapped in once it arrives.

Compared with the regular compaction loop, which waits for the summary, just two things change. The request runs alongside the conversation, and the swap is deferred until the block is back. The compaction request, the block it returns, continuing from the summary, and handling a missing summary or an error all work as they do in the loop.